**The custom video guide in the Zoom plugin**

The custom video guide is one of the use-case pages in the partner-built Zoom plugin for Claude, which lives in Anthropic's `knowledge-work-plugins` repository on GitHub. It covers building fully branded video applications with the Zoom Video SDK. In such an application the developer supplies the UI, the branding and the user experience, while Zoom's infrastructure powers the video underneath. The guide lists a single skill as needed for this work, `zoom-video-sdk`, and marks it as the primary skill.